**Keeping the cache for an hour**

Claude Agent SDK sessions spaced more than 5 minutes apart can outlast a 5-minute prompt cache. Asking for cache entries that live one hour is a trade: each write costs more than a 5-minute write, in exchange for more cache reads. One switch makes that request for both the main conversation and everything outside it, though per-bucket settings like `promptCacheTtl` take precedence. The switch is `ENABLE_PROMPT_CACHING_1H`, set in the shell, the container, or `options.env`, as in this TypeScript example:

```typescript
const options = {
  env: { ...process.env, ENABLE_PROMPT_CACHING_1H: "1" },
};
```